At a logistics startup on a Claude Team plan, only two of the engineers write code that calls Claude programmatically. Their manager, Wei, has been drafting a table that lists a separate allowance for each employee, hoping to work out how much the company has in total for its route-planning prototype.

The table is unnecessary. Claude Team plans include monthly credits for the Claude API, and the credits for all seats are pooled into one monthly balance instead of being held seat by seat. Wei has a single number to track. He also needs to know its limit: the pooled balance is capped at $500. The pool follows the seat count, so it grows as seats are added, but a larger team does not receive more than $500 in a month. This API usage is never charged to the Claude plan itself.